**We don't have exact traffic forecasts yet. Can we still ask for higher limits?**

*Our product is prelaunch on Claude Models on Google Cloud (Anthropic managed), so any figure I give would be a guess.*

Rough estimates are accepted for the numbers, but no field can be left blank. Open the **Rate limits** page in the Claude Console, click **Request higher limits**, complete the form, and click **Send request**. Anthropic Support reviews it and answers at the contact email you entered.

Check your entries before sending, since an organization gets one request per 24 hours. The form is unavailable to organizations that have HIPAA readiness enabled, a zero data retention (ZDR) arrangement, or customer-managed encryption keys (CMEK) turned on. Those organizations go through their Anthropic account representative or sales.